# Decision Guide: Let the Data Set the Design

Several design choices in the data-visualization skill of Anthropic's Data Analyst plugin depend on what the data looks like. Work through these questions before styling a chart.

**Is it a bar chart or a line chart?**
- Bar chart: begin at zero, always. The skill's reason is that a bar spanning 95 to 100 makes a 5% difference look larger than it is.
- Line chart: a non-zero baseline is acceptable when the range of variation is meaningful.

**Does it show time or a comparison?**
- Time series: make it wider than tall, at an aspect ratio of 3:1 to 2:1.
- Comparison: a squarer shape is fine.

**What kind of values will color represent?**
- Ordered values (sequential data): use one hue, graded from light to dark.
- Values around a meaningful center (diverging data): use a two-hue gradient with a neutral midpoint.
- Separate categories: use distinct hues, and stop at 6–8, beyond which the chart gets confusing.

**Would red and green be the only colors?**
- If so, change them. According to the skill, red-green colorblindness affects 8% of men, and blue/orange should serve as the primary pair.

**Do the categories have a natural order?**
- Yes, as with months or stages: keep that order.
- No: sort them by value, not alphabetically.

**Does each visual element carry information?**
- Gridlines, borders and backgrounds that carry none count as chart junk and should be removed.
- White space is the opposite case. The skill considers it good and advises against cramming charts together.